An engineer built a launch demo several weeks before the model it used was released, and he now wants to publish it in the anthropics/claude-code-playground repository on GitHub. His prompts and notes still describe the pre-release setup, and one comment mentions a feature that has not shipped.

The repository's pre-flight checklist, `_template/PREFLIGHT.md`, which contributors complete before opening a pull request, has an item for this. Every entry must be built on, or re-run on, publicly available models only, and no unreleased models or features may be used or mentioned. The README template, `_template/README.md`, adds that anything built before a launch must be re-run on the public model before it lands in the repository.

He re-runs the demo on the public model, records that model by its public name in the README, and removes the mention of the unshipped feature.